**`skills/list` may return an empty or partial listing**

`skills/list` enumerates the skills (directories of agent instructions with a `SKILL.md`) that a Model Context Protocol (MCP) server serves, but its output is not guaranteed to be exhaustive. SEP-2640, the Skills Extension proposal created on 2026-04-23 and retained as a Final historical record, says that a server MAY return an empty or partial listing when its catalog is large, generated on demand, or otherwise unenumerable. The matching rule for host applications is that they MUST NOT treat such a listing as proof that the server has no skills.